A solo developer has been building a language-flashcard app on his personal Claude Console account. Two friends are joining, and he wants a script to set up a workspace for each of them. He tries to get a key for managing accounts and finds that he can't make one.

The credential he is after is a Console Admin API key, which lets a program call the Admin API to manage members, invites and workspaces. An individual Console account can't create an Admin API key. Using the Admin API requires setting up an organization first.

A second condition applies inside the organization: the person who creates the key needs the admin role in that Claude Console organization. Once he has both, he signs in, opens `platform.claude.com/keys/admin-keys`, and clicks **Create admin key**.